**Claude sometimes just answers the question itself when I need it to go through one of my tools. Is there a setting that makes the call mandatory?**

The feature is called forced tool use, and it makes Claude call a tool even when a direct answer would be possible. In the Claude Messages API you turn it on through the `tool_choice` parameter, using one of two types. Type `tool` requires a tool that you name, and type `any` requires a call but lets Claude pick the tool:

```python
tool_choice={"type": "tool", "name": "get_weather"}
tool_choice={"type": "any"}
```

Model support is limited. Claude Opus 5 accepts both types. Claude Fable 5.2 and 5.1, Claude Mythos 5.2 and 5.1, Claude Opus 5.6 and 5.5, and Claude Sonnet 5.6 and 5.5 return a 400 error for either one.